A bakery's overnight baker clocks in late on Tuesday evening and clocks out early Wednesday morning. The owner, getting payroll ready, wonders which day those hours should count toward.

If the bakery uses the payroll-prep skill in Anthropic's Small Business plugin, the default is the starting day. The skill has Claude arrange timesheet hours as one row per person per day, so an overnight shift needs a date, and the rule reads: "A shift crossing midnight belongs to the day it started, unless the owner's policy says otherwise." The baker's whole shift goes on Tuesday's row.

The exception matters. An owner whose business has its own policy for overnight shifts can state it, and that policy takes precedence over the start-day default. With no such policy, the clock-in date decides.